**Dealing with disapproved or limited products**

A product in Google Merchant Center may be disapproved or limited, and problems can appear as item issues or at the level of the account. A Claude user who wants to find and fix these disapprovals, and to see which countries each issue affects, has a dedicated skill in the Google Merchant Center by Markifact plugin. It works through Markifact and is called google-merchant-center-disapprovals.